**Claude Console pages outside the AWS gateway**

**Usage**, **Cost**, **Logs**, **HIPAA compliance**, and **Spend limits** in the Claude Console for Claude Platform on AWS don't go through the AWS gateway, where IAM actions govern access. Their requests reach Anthropic directly and bypass IAM action checks. Three more pages work this way apart from one element each: **Rate limits** (except the **Request higher limits** button), **Agents overview** (except the list of agents), and **Compliance** (except the **Compliance API** toggle).